**Our main service has been through years of human code review, and we patch dependencies quickly. Isn't that enough coverage?**

Not according to Anthropic. Its guidance "Preparing your security program for AI-accelerated offense," published the same week that Project Glasswing was announced, draws a line between two problems. Patching addresses known vulnerabilities in the software you depend on, while your own codebase holds unknown ones that patching leaves in place. Anthropic argues that most long-running production code has been reviewed by humans many times but never examined by a frontier model, and that this kind of analysis tends to surface new issues that reviewers overlooked. Scanning proactively can identify vulnerabilities within reach of modern LLMs before attackers discover them.